A contractor has left the ferry-timetable project, and the team has replaced the GitHub token he originally generated. One Claude Managed Agents session still has the timetable repository mounted with the old token. The developer on call wonders whether she must open a new session just to supply the new one.

The Go SDK lets her change the token on the existing mount. A mounted repository is a session resource, and `client.Beta.Sessions.Resources.Update` modifies it:

```go
_, err = client.Beta.Sessions.Resources.Update(ctx, repoResourceID, anthropic.BetaSessionResourceUpdateParams{
    SessionID:          session.ID,
    AuthorizationToken: "ghp_your_new_github_token",
})
if err != nil {
    panic(err)
}
```

`repoResourceID` is the resource's ID, obtained from `client.Beta.Sessions.Resources.List`. The session's ID travels inside the params as `SessionID`. The replacement token is assigned to `AuthorizationToken` as a plain string, with no `anthropic.String` around it.